Programmatic tool calling (PTC), the Claude API feature in which Claude writes a script that invokes tools as functions in the code execution container, suits two situations. The first is a task with many sequential tool calls. The second is a task with large intermediate results that should be filtered before they hit the context window. Standard tool use, by comparison, makes a round trip for each call and places every result in Claude's context.